**Side by side: the quality, cost and seconds tests in a Claude API latency search**

Three of the five decision rules in a measured latency search judge a configuration (one combination of model, effort and thinking) against a number. All three are written down before any comparison, once the noise is known, which is the gap between two identical runs of the current setup.

| | Rule 2: quality | Rule 3: cost | Rule 4: seconds |
|---|---|---|---|
| Written down | The bar as a number (the user's choice or the default) and a test for clearing it | The cost limit per task | The test for a real difference in seconds |
| Example or scope | The lower end of the interval over tasks is at or above the bar | Applied to whole configurations | Also fixes the task subset for the quick first pass |
| Near the line | Another pass, then "undecided" if still inside the noise | Counts as within the limit | Configurations the test cannot separate are tied |

The bottom row shows the asymmetry. A quality point estimate inside the noise of the bar gets measured again whether it sits just above the bar or just below, so quality has three possible verdicts: clears, misses, undecided. A cost per task inside the noise of the limit needs no further pass, because it is accepted as within the limit. The phrase "no more than today's cost" gets that same allowance.

The quality bar determines which configurations are kept, and it has no say over which ones are tested. Early dropping belongs to rule 4, which names a margin under the bar for the quick first pass, such as the quality noise plus a few points. A configuration that falls further below the bar than that margin leaves the search.